The `run` endpoint of a scheduled deployment in Claude Managed Agents (beta) executes the deployment outside its cron schedule. A call creates an agent session immediately and writes a deployment run, the record of the attempt, with `trigger_context.type: "manual"`. It suits testing a deployment before committing to the schedule. The Python SDK exposes it as `client.beta.deployments.run()`:

```python
run = client.beta.deployments.run(deployment.id)
```